The Legal plugin's `/brief` skill in Claude Cowork can be tailored by asking Claude to customize it, for example:

```
Customize the /brief skill from the Legal plugin for my team. Our reviews and past decisions live in [where our reviews are stored] — set up the daily memo and the topic brief around how my reviews are structured and the format I read fastest.
```

Claude goes through the document store and templates with the user, rewrites the skill to match, and presents the result as a file card. Selecting **Save plugin** adds it to the account.